Finding out where the cursor is, as an (x, y) pixel coordinate, is done in the Claude Messages API computer toolset with the action named `cursor_position`, whose input type is `ComputerCursorPositionInput`. Entering a string on the keyboard is a different action. The string goes in the `text` field of a `ComputerTypeInput`, and the action is called `type`.

```
input: ComputerCursorPositionInput
name: "cursor_position"

input: ComputerTypeInput
name: "type"
```